**Self-check: four scenarios on managing Agent Skills, with answers**

Agent Skills are directories (a `SKILL.md` file plus bundled files) that support specific workflows for Claude. Try each scenario before reading its answer.

**1.** A manager asks why Skill folders should move from a shared drive into Git. Name the benefits.

*Answer.* There are three: changes are tracked in a history, edits can be code reviewed through pull requests, and the team gains the ability to roll back.

**2.** A new version of an incident response Skill was promoted yesterday and is now failing evaluations in production. The author expects to have a fix next week. What happens today?

*Answer.* The team reverts to the last known-good version immediately. This works because the previous version was maintained as a fallback.

**3.** An accountant's active Skill set includes data validation, audit preparation, report generation, code review and proposal generation. Which Skills belong there?

*Answer.* The first three, which form a finance bundle. A role-based bundle should hold only the Skills relevant to that role's daily workflows, keeping the active set focused. Code review goes to engineering with deployment workflows and incident response. Proposal generation goes to sales with CRM operations and pipeline reporting.

**4.** A production service calls the Claude API with a custom Skill and never sets `version`. A colleague in the same workspace uploads an experimental version. When is production affected?

*Answer.* Right away. Without `version`, requests use the latest version, whoever in the workspace uploaded it. Pinning the Skill to a specific version in production prevents this.